`client.beta.sessions.events.stream` opens the event stream of a Claude Managed Agents session in the Python SDK, and it delivers only the events that occur after it has opened. The stream-first ordering follows from that: open the stream, then send the message while the stream is live, so that nothing from the start of the turn is missed.

```python
with client.beta.sessions.events.stream(
    session_id=session.id,
) as stream:
    client.beta.sessions.events.send(
        session_id=session.id,
        events=[{"type": "user.message", "content": [{"type": "text", "text": "Review the auth module"}]}],
    )
    for event in stream:
        ...  # process events
```